**Decision guide: which Retool plugin tools match the job?**

The Claude marketplace listing for the Retool plugin says that it connects Claude directly to a Retool workspace, letting its user manage users, configure resources and run admin operations directly from Claude Chat or Code. This guide matches common jobs to the plugin's tools, going by the tool names.

**If the job concerns existing users,** two tools apply. `retool_list_users` is the listing tool and `retool_get_user` is the single-user tool.

**If the job concerns inviting people,** look to the six user invite tools. `retool_create_user_invite` and `retool_delete_user_invite` name the creation and removal of an invite, while `retool_list_user_invites` and `retool_get_user_invite` name the lookups. An invite's attributes have their own pair, `retool_set_user_invite_attribute` and `retool_delete_user_invite_attribute`.

**If the job concerns resources,** the plugin has four tools. `retool_list_resources` and `retool_get_resource` are the general ones. Where TypeScript is involved, the relevant names are `retool_get_resource_typescript_definitions` and `retool_execute_resource_typescript`.

**If the job concerns apps,** there are three choices. `retool_list_apps` and `retool_get_app` follow the same list-and-get naming as the user and resource tools, and `retool_generate_react_app` is the tool named for generating a React app.

One distinction is easy to miss. Users and user invites are separate groups in the Retool plugin: the user tools are named only with list and get, whereas the invite tools also carry create, set and delete.